Deepline, a go-to-market plugin in the Claude marketplace, lists the skills it includes under "What's included". Among them are account-signals, build-tam, build-view, clay-to-deepline, deepline-ads-audiences and deepline-analytics. These six cover company watchlists, Total Addressable Market lists, shared result views, migration to Deepline, ad audiences and business analytics, in that order.